An organization using Code Review in Claude Code can choose to skip reviews of the pushes that PR Steward makes. Once that choice is made, such a push isn't reviewed, and the pull request's **Claude Code Review** check run explains why with the title **Code review skipped: PR Steward's own push**. A review is still available on request through a comment on the pull request:

```
@claude review
```